**Which score gets reported after iterating on a Claude app?**

An analyzer that reads eval transcripts to propose fixes will repair the particular cases it sees, so the reported score has to come from cases it never read. In a hill-climb (repeated rounds of analyze, change, run and record on a Claude-powered app), those unread cases are called the test set. They run each round next to the cases the analyzer does read, known as train. The best round is chosen by test score, and that score is the headline. This two-way arrangement is the default split.